# How to verify a Claude Code session token in Python with PyJWT

An internal service that receives `CLAUDE_CODE_SESSION_ACCESS_TOKEN` from a Claude Code self-hosted environment (public beta, Team and Enterprise plans) runs seven checks:

1. **Prefix.** The value has the shape `sk-ant-cc-<base64url header>.<base64url payload>.<base64url signature>`. Refuse anything without `sk-ant-cc-`, then strip it so the library sees a plain JWT. Anthropic-hosted cloud sessions use `sk-ant-si-` and a different key set.
2. **Signature.** Accept only ES256, ES384, or ES512 in the `alg` header (ES256 means ECDSA on P-256 with SHA-256), and use the published key whose `kid` matches the header.
3. **Issuer.** `iss` must equal `ccr`.
4. **Audience.** The `aud` array must include your `ccpool_...` environment ID. This shuts out tokens issued to other organizations. Copy the ID from the environment's detail dialog on the **Cloud environments** admin page, or from the `ccr:pool_id` claim of one of its session tokens.
5. **Role.** `ccr:role` must equal `session_worker`.
6. **Expiry.** `exp` must not be in the past.
7. **Identity.** Read the creator from `act`.

Standard JWT libraries cover this sequence. Python's `PyJWT` ships a client for JSON Web Key Sets (JWKS), and Node.js has `jose`, which takes care of JWKS fetching, caching, and `kid` selection.

```python
import jwt
from jwt import PyJWKClient

PREFIX = "sk-ant-cc-"
EXPECTED_POOL_ID = "ccpool_..."
jwks = PyJWKClient("https://api.anthropic.com/v1/code/.well-known/jwks.json")

def verify_session_token(raw: str) -> dict:
    if not raw.startswith(PREFIX):
        raise ValueError("not a self-hosted runner session token")
    token = raw.removeprefix(PREFIX)

    signing_key = jwks.get_signing_key_from_jwt(token)
    payload = jwt.decode(
        token,
        signing_key.key,
        algorithms=["ES256", "ES384", "ES512"],
        issuer="ccr",
        audience=EXPECTED_POOL_ID,
    )
    if payload.get("ccr:role") != "session_worker":
        raise ValueError("token is not a session_worker token")

    return payload.get("act") or {}
```

Sessions behind a self-hosted Agent Proxy receive proxy-only tokens by default, so this code applies to runners registered directly.